**When none of the sign-in options match**

At a shipping company, the only way to get a token for the model provider is to ask an in-house secret broker. Tunde, who is rolling out Claude Desktop on 3P to the dispatch planners, looks through the app's built-in interactive sign-in options and finds none that talks to this broker.

His case calls for a credential helper, an executable on the user's machine that prints an inference token to stdout for Claude Desktop on 3P to use. A helper is the right choice when the token comes from an internal secret broker, a CLI, or an SSO flow that the built-in interactive sign-in options don't cover.

Tunde wraps the broker request in an executable that prints the token, and he points the `inferenceCredentialHelper` key at it. Claude Desktop then runs it whenever it needs a credential for the configured inference provider.